**Does Anthropic's fluency study measure whether people use AI ethically, like being honest that Claude helped?**

It doesn't. The AI Fluency Index (February 2026) builds on the 4D AI Fluency Framework, which defines 24 behaviors of safe and effective human-AI collaboration, but the study assessed only the 11 that are directly observable in Claude.ai conversations. All behaviors tied to responsible and ethical use of AI outputs take place outside those conversations and weren't captured. Being honest about AI's role in your work is one of the 13 unmeasured behaviors, as is considering the consequences of sharing AI-generated output. Anthropic said it planned to assess the unobservable behaviors with qualitative methods in future work.